Priya, a platform engineer at a logistics firm, has an agent that a colleague already created in Claude Managed Agents. She wants her Terraform configuration to read its details. The Anthropic Terraform provider, installed from the source address `anthropics/anthropic` and currently in public beta, offers the `anthropic_beta_agent` data source, which reads a Managed Agents `agent`. It needs exactly one argument: `agent_id`, a String holding the unique identifier of the agent to retrieve.

```hcl
data "anthropic_beta_agent" "dispatch" {
  agent_id = var.agent_id
}
```

The other two arguments, `version` and `betas`, are optional, so Priya can leave them out. Because the provider is beta pre-release software, breaking changes may later require updates to her configuration.